**Q: Our deploy script treats every 503 as "nothing was saved." Is that safe for plugin version uploads?**

No. When the Create Plugin Version endpoint of the Claude Enterprise Plugins API (`POST /v1/organizations/plugins/{plugin_id}/versions`) answers with HTTP 503 and `error.details.error_code` set to `registration_pending`, the version has in fact been stored. It just isn't usable yet. What finishes the job is a later version create on that same Plugin, which completes the pending one. Have your script check the error code and handle this case separately from other failures. Any follow-up create counts toward the limit of 60 requests per minute per organization, which all Plugins API requests that create, change, or delete something share.